Credentials other than API keys are also subject to the Claude API restrictions on `limited` cloud sandboxes in Claude Managed Agents (beta). A Claude API access token fails in the same cases as an API key. Other Claude credentials from another organization, meaning one that is not the session's organization, fail on every restricted call. Apart from the errors that already apply, the restrictions are staged from December 14, 2026.